**The PetWorld loyalty program example: how `context` affected the reply**

The PetWorld loyalty program example in the Claude Cookbook citations notebook, which uses `claude-sonnet-5-5` through the Claude API, shows a document block's `context` field at work. That field warned that the article had not been updated in 12 months. Claude acted on it by closing with a note that some program details may have changed and that the user should verify the current terms with PetWorld directly. The closing text block carried no citations. All three citations in the response quoted only the article text supplied in the document's `data` field.